Getting a summary, a polished deliverable or working code out of a Miro board starts with the board's URL. Given any such URL, Claude can read how the board is structured and what it contains, and the working code is generated from the user's designs. This capability comes from the Miro plugin, which connects Claude Code directly to the user's Miro boards.